If Claude Tag's Amplitude sign-in connector should be available in only some places, the admin needs to settle its reach before clicking **Sign in with Amplitude**. Finishing the sign-in saves the credential, and saving can turn it on in all workspaces and channels immediately. That organization-wide default applies to the first credential for a given service, Amplitude included, when it is added from the **Claude's connectors** tab.